**Q: Our shop is on Perforce, with a few old SVN repos. Since worktrees are a git thing, I guess isolated parallel sessions in Claude Code are off the table for us?**

They're still possible. Claude Code has native support for git worktrees, which let parallel sessions work in isolation, and teams on non-git version control systems can get the same isolation through hooks. For Mercurial, Perforce or SVN, define two hooks in your `settings.json`: `WorktreeCreate` and `WorktreeRemove`. Once those are defined, your Perforce and SVN projects have the isolation that git users get from the built-in worktree support in Claude Code.